# Worked example: from forecast schema to text for the model

Suppose a Model Context Protocol (MCP) server written with the TypeScript MCP SDK (2.0.0 or higher) needs a `get_forecast` tool, as in the weather server tutorial. One zod definition gives rise to three things: a contract for clients, a compile-time type and readable text.

First comes the output schema, which lets clients know in advance what data shape the tool returns. The strings given to `.describe()` explain fields to readers of the schema.

```typescript
import * as z from "zod/v4";

const forecastOutputSchema = z.object({
  latitude: z.number().describe("Latitude the forecast is for"),
  longitude: z.number().describe("Longitude the forecast is for"),
  periods: z
    .array(
      z.object({
        name: z.string(),
        temperature: z.number().int(),
        temperature_unit: z.string(),
        wind_speed: z.string(),
        wind_direction: z.string(),
        detailed_forecast: z.string(),
      }),
    )
    .describe("The forecast periods, soonest first"),
});
```

The coordinates are numbers, and `periods` is ordered with the nearest period at the front. Within a period, `temperature` is an integer and the other five fields are strings.

Next, the type is derived from the schema instead of being written a second time:

```typescript
type Forecast = z.infer<typeof forecastOutputSchema>;
```

Thanks to `z.infer`, the compiler verifies that a value declared as `Forecast` matches the schema.

Finally, a formatting helper converts one period into lines for the model to read:

```typescript
function formatPeriod(period: Forecast["periods"][number]): string {
  return [
    `${period.name}:`,
    `Temperature: ${period.temperature}°${period.temperature_unit}`,
    `Wind: ${period.wind_speed} ${period.wind_direction}`,
    `Forecast: ${period.detailed_forecast}`,
  ].join("\n");
}
```

A sibling helper, `formatAlert`, does the same for weather alerts, with lines such as `Event: ...`.